Reading less of the prompt from the cache and still paying 39% less sounds contradictory, yet Anthropic recorded exactly that on its long triage job with Claude Sonnet 5 on August 19, 2026. Cache reads covered 95% of prompt tokens with no lever and 85% with the lever in question. That lever acted on search results longer than 2,000 characters, and because the 20-issue version of the job produced none that long, it left that run untouched. Anthropic calls this context lifecycle lever the prune.